# Worked example: AppRole login to Vault Enterprise from Docker Compose

A team runs a self-hosted Claude Managed Agents server with Docker Compose. Its `compose.config.yaml` has no `secret_store.type`, so vault credentials are kept in the database. The team wants to use its Vault Enterprise server as the secret manager.

Of the four values that `secret_store.type` accepts (`aws_secrets_manager`, `gcp_secret_manager`, `azure_key_vault` and `hashicorp_vault`), the last is the match. The team's Vault setup has these properties:

- It is served at `https://vault.internal.example.com`, with a certificate signed by an internal authority.
- The namespace is `platform`.
- The KV version 2 secrets engine is at `agents-kv`.
- AppRole, the Vault login method based on a role ID and a `secret_id`, is mounted at `approle`.

Those properties translate into this block:

```yaml
secret_store:
  type: hashicorp_vault
  prefix: managed-agents/
  address: https://vault.internal.example.com
  namespace: platform
  mount: agents-kv
  ca_cert_file: /etc/cma/vault-ca.pem
  approle:
    role_id: example-role-id
    secret_id_file: /etc/cma/vault-secret-id
```

`address` is mandatory and uses `https://`. `mount` is written out because the engine isn't at the default path, `secret`. `namespace` is the Enterprise namespace that holds the mount and the login method alike, and `ca_cert_file` supplies, in PEM form, the authority that signed Vault's certificate.

Under `approle`, both lines are required. `role_id` is the ID of the role that the server logs in as. `secret_id_file` is a path, so the `secret_id` itself sits in that file and stays out of the YAML. The team leaves out `secret_store.approle.mount_path` because its default, `approle`, is already correct.

To finish, the team runs `docker compose restart cma-server` and checks that `docker compose ps cma-server` reports `healthy`.